**Decision guide: should an external key be bound to a user profile?**

The Claude API's beta Create External Key endpoint registers a KMS key as an external key config. Its optional `user_profile_id` parameter forces a permanent choice, so settle it before calling. A user profile represents one of your customers.

*The key belongs to a customer.* Set `user_profile_id` to that customer's user profile. The key can then be attached only to a Workspace that has the same user profile, and the binding can never be changed.

*The key is your organization's own.* This is the only case in which the field may be omitted; never omit it for a customer's key. An unbound key can be attached only to a Workspace that has no user profile, and no profile can be added to it later.

| Owner of the key | `user_profile_id` | Workspaces it can attach to |
|---|---|---|
| A customer | That customer's profile ID | Those with the same user profile |
| Your organization | Omitted | Those with no user profile |

For a customer's AWS KMS key, the call looks like this:

```bash
curl https://api.anthropic.com/v1/organizations/external_keys \
    -H 'Content-Type: application/json' \
    -H 'anthropic-version: 2026-10-21' \
    -H "Authorization: Bearer $ANTHROPIC_API_KEY" \
    -d '{"provider_config": {"kms_arn": "arn:aws:kms:us-east-1:111122223333:key/abcd1234-5678-90ab-cdef-000011112222", "type": "aws"}, "user_profile_id": "uprof_01SDCCSbTxrXDpWc1phhtcfK"}'
```

The AWS `provider_config` in the example response for this call also carries `region` and `role_arn`. Apart from the general HTTP errors, the endpoint can fail with `user_profile_not_found` (HTTP 400) or `sandbox_egress_restricted` (HTTP 403); both appear in the response body as `error.details.error_code`.